Plain reply or structured output? The answer determines how a Java program collects the outcome of a streamed Claude request. For structured output described by a class such as `BookList`, pass that class and get the typed message: `accumulator.message(BookList.class)`. For the ordinary `Message`, pass nothing: `accumulator.message()`, which throws if the stream was not consumed to the end. Both calls are made on the Anthropic Java SDK's `MessageAccumulator` after it has been given the stream's events.